**Authentication models in the Zoom plugin's team-chat skill**

The team-chat skill is part of the partner-built Zoom plugin, a Claude plugin for planning, building and debugging Zoom integrations that is kept in Anthropic's knowledge-work-plugins GitHub repository. It explains that Zoom Team Chat integrations commonly use one of two auth models. The first is User OAuth (authorization code), which goes with the user-level Team Chat API. The second is client credentials, which goes with the bot-level Chatbot API.